A full picture of project usage in a Claude Enterprise organization takes two requests, because two kinds of project are reported separately and share no IDs. Classic projects bundle chats; their numbers can decline as users move on, since usage in the new projects experience is not counted with them. In that experience, Claude coordinates related work in one ongoing conversation and starts a thread per task. The Claude Enterprise Analytics API paths, classic first, are:

```
/v1/organizations/analytics/apps/chat/projects
/v1/organizations/analytics/projects
```